A marketing coordinator who never touches a terminal uses Claude Cowork and wants to try an add-on made by another user. She lands on a GitHub page showing shell commands and worries that she has to run them.

Those commands, in the README of anthropics/claude-plugins-community, are listed under Claude Code. For Claude Cowork, the README's "Using this marketplace" part gives a single instruction with no commands: install plugins from claude.com/plugins. She will also see a second, similar address at the top of the page. The deprecation warning there says the repository will be archived and then deleted, and it tells readers to find plugins at claude.ai/plugins.